A paradigm shift in the way organizations go about transforming legacy systems: that is how Anthropic characterized the arrival of a class of coding tools in its Code Modernization Playbook. The models it cited were Sonnet 4 and Opus 4.1, offered as examples of advanced coding models. The tool it named as drawing on those models, and as representative of the class, was Claude Code.